An administrator who wants Claude Code sessions across an organization to neither send nor receive cross-session messages needs two pieces: permission rules that remove the sending and listing tools, and a refusal of incoming messages. Afterward every session still has an inbox socket bound, yet each message reaching it is dropped before Claude sees anything. Messaging to subagents and agent-team teammates stops as well, since it depends on the denied `SendMessage` tool. Both pieces go in managed settings:

```json
{
  "permissions": {
    "deny": ["SendMessage", "ListAgents"]
  },
  "crossSessionInbound": "refuse"
}
```